A real estate portal rewrites 200,000 old property blurbs with a script that calls Claude Sonnet 5.5 one listing at a time. No visitor is waiting on the results, yet each call is billed at the full rate.

The Batch API suits this job. It processes large volumes of requests asynchronously, meaning that results aren't returned in a live exchange, and it takes 50 percent off both input and output tokens. For Claude Sonnet 5.5, the standard $2 input and $10 output per million tokens drop to $1 and $5.

Suppose the rewrite uses 100 million input tokens and 40 million output tokens. Standard pricing gives $200 plus $400, or $600. Through the Batch API it is $100 plus $200, or $300. Prompt caching multipliers stack with the discount, while fast mode is not available with the Batch API.